A DevOps engineer is moving her company's Claude Code sign-in service from a Kubernetes cluster to Cloud Run and plans to reuse the config file unchanged, with every secret read from one folder.

That won't carry over, because Cloud Run can't mount multiple secrets into one directory. The Google Cloud worked example for Claude apps gateway, which is not a supported production deployment, delivers Secret Manager secrets differently on each platform.

On GKE, the Secret Manager CSI driver mounts them as files, and `gateway.yaml` references `${file:/secrets/jwt-secret}`, `${file:/secrets/oidc-client-secret}` and `${file:/secrets/postgres-url}`.

On Cloud Run, `gateway.yaml` itself mounts as a file and the other three secrets inject as environment variables. She changes those three references to `${GATEWAY_JWT_SECRET}`, `${OIDC_CLIENT_SECRET}` and `${GATEWAY_POSTGRES_URL}`.